Signing in and approving a developer's OAuth app for Linked billing take place on Claude's approval page at `auth.claude.com`. The user, someone at the customer's company, gets there through a browser redirect issued by the product's back end. What triggers that redirect is a click inside the product on the "Link your Claude organization" button. Linked billing, which has the customer's Claude organization pay for usage, is part of the Claude Platform OAuth beta.